**No application needed to work on MCP authorization**

An engineer connecting Model Context Protocol (MCP) servers to an enterprise identity provider, a developer shipping authorization in an MCP client or server, or an identity-provider vendor does not have to apply anywhere before contributing to MCP authorization discussions. These are the people the MCP Authorization Interest Group particularly wants to hear from, though the door is open to everyone else too. Nobody approves newcomers: a person can enter the channel, show up to a call or contribute right away.